**Catching a bad-credential response in six languages**

When the Claude API rejects an API key, it returns status 401. Guessing the exception name from another language often fails here, because the Anthropic SDKs split between two words. "Unauthorized" appears in C# (`AnthropicUnauthorizedException`) and Java (`UnauthorizedException`). "Authentication" appears in PHP (`AuthenticationException`) and in Ruby, TypeScript and Python, which share `AuthenticationError`. A 401 belongs to the non-retryable errors.